The first test call from a ski resort's snow-report writer comes back with HTTP status 403, and the message contains the words `requires data sharing`. The developer had just pointed the tool at `claude-opus-5-6` on Claude Models on Google Cloud (Google managed).

That message identifies the cause. Requests to Claude Opus 5.6 on this offering are refused with a 403 error as long as data sharing is off. The exemption covers projects that were approved to use the model with zero data retention.

The next move depends on retention needs, because data sharing lets Anthropic access your prompts to Claude Opus 5.6 and the model's responses. Turning it on meets the requirement that the error names. A team that needs zero data retention should keep the setting off and contact its Google Cloud or Anthropic account team.